Adalat AI implemented the Claude API integration for its WhatsApp court-information chatbot in 2 days and had the first working prototype operational within 1 week. CTO Arghya Bhattacharya said "The biggest implementation challenge wasn't actually Claude." He pointed instead to the surrounding infrastructure: integrating with India's fragmented court data systems, handling the WhatsApp Business API, managing multilingual flows, and building the case identification layer that sits upstream of the LLM.